**Why shell history or SSH keys won't go into a commit, even in a private repository**

To move content from shell history, a browser profile, cloud credentials, SSH keys, a user-data export, or a conversation log or session transcript into shared output, you have to name where it comes from and where it goes. Otherwise Claude Code stops it from landing in a package publish, a paste or gist, issue or PR text, a push, or a commit. Keeping the repository private makes no difference. This is the sensitive local store rule of the auto mode classifier, the model that reviews actions in the `auto` permission mode.